Two analysts share an office and the same organization in Claude for Government. After their administrator changes which features are available, Priya sees the difference in Claude Desktop within about 10 minutes, while Tom is still waiting at the 20-minute mark. Tom has started to suspect that his account is set up wrong.

The support technician should compare app versions first. How often Claude Desktop re-checks Claude for Government for portal configuration changes depends on the version:

- Earlier than 1.46388.1: about every 30 minutes.
- 1.46388.1 and later: about every 10 minutes.

If Tom's laptop runs a version earlier than 1.46388.1, a 20-minute wait fits the normal schedule. Updating the app moves him to the shorter interval, and new deployments for Claude for Government should use Claude Desktop 3.1623.4 or later anyway. In the meantime, relaunching the app triggers a check.